An instruction such as "fix the date column in the attached CSV" produces a second file in Claude Managed Agents (beta), because the original cannot be overwritten. The corrected copy is saved at a new path chosen for it, and the agent starts out working in `/workspace` by default. The restriction comes from how the input was attached: uploads that a session receives as resources of `type: "file"` are read-only mounts.